Between client visits, a sales manager wants to ask about his email and his team's messages out loud, with no typing. He has already linked both accounts to Claude and asks whether a spoken conversation can use them. It can: Claude's voice mode reaches the tools a user has connected, with Gmail and Slack as examples, a capability that arrived in beta on July 23, 2026. How many tools he can use depends on his plan. The Free plan includes one connected tool in voice mode, which would give him Gmail or Slack but not both. Paid plans include all of a user's connected tools, so with a paid plan he can reach the two of them by voice.